**`connector_display_name`: null cases and uniqueness**

`connector_display_name` is a nullable string on rows of Get Connector Usage (`GET /v1/organizations/analytics/connectors`), a Claude API endpoint for Claude Enterprise organizations that requires the `read:analytics` scope. It is null in three situations: `connector_name` is already a readable name, the opaque id in `connector_name` cannot be resolved to one of the organization's connectors, or display-name resolution is not enabled for the organization. Display names are not unique. The same connector's claude.ai usage can also show up on a separate row that has a readable `connector_name`.